**Can I reuse the token at `AWS_WEB_IDENTITY_TOKEN_FILE` for the Claude API?**

*My EKS pod already has a projected token there, so surely I can point the Anthropic SDK at it.*

No, that token has the wrong audience. When the EKS pod identity webhook sees the `eks.amazonaws.com/role-arn` annotation, it automatically projects a token and exposes the path as `AWS_WEB_IDENTITY_TOKEN_FILE`. This is the IRSA token (IAM roles for service accounts). It carries `aud: sts.amazonaws.com` and exists for assuming AWS roles and making AWS API calls.

The Workload Identity Federation exchange with Anthropic needs a second token. Project it with the Anthropic audience and mount it at a dedicated path:

```yaml
- serviceAccountToken:
    audience: https://api.anthropic.com
    expirationSeconds: 600
    path: token
```

The pod then holds two tokens, one for AWS and one for the Claude API.